Before a modification reaches a regulated environment, it should be documented and reviewed. That practice is called change control, and it is part of how software supporting regulated development and manufacturing meets Good Practice (GxP) expectations and, where electronic records and signatures are involved, 21 CFR Part 11. The recommendation to design for it from the outset comes from Anthropic's Enterprise AI Transformation Guide for Life Sciences.